**`mcp.log` in Claude for Desktop**

`mcp.log` is a file in Claude for Desktop's log directory, which is `~/Library/Logs/Claude` on macOS and `~/.config/Claude/logs/` on Linux. It holds general logging about Model Context Protocol (MCP) connections and about connection failures. It is separate from the per-server files named `mcp-server-SERVERNAME.log`, which carry the stderr output of individual servers.